One shared template generates every function entry for an orchestra's assistant, which handles rehearsal rooms, sheet-music loans and touring. The template adds a "keep out of the prompt until needed" setting, and the lookup utility was generated from it too. Each call to `claude-opus-5-6` now returns a 400: "At least one tool must have defer_loading=false. All tools cannot be deferred."

The setting is `defer_loading: true`, and the utility is the Claude API's tool search tool. The error appears when the flag is on every tool, the search tool included. A deferred tool loads only after being discovered through search, and the search tool itself must never carry the flag. Declare it outside the template:

```json
{
  "type": "tool_search_tool_regex_20251119",
  "name": "tool_search_tool_regex"
}
```

It also pays to leave the 3–5 most frequently used tools non-deferred, so that Claude can call them without searching first.